Helm chart, spawn script, and SDK poller each divide two jobs differently when Claude Managed Agents (beta) runs one self-hosted sandbox per session. The jobs are claiming work and launching the sandbox. In the Helm chart setup, a dispatcher from Anthropic claims the work and starts one pod per session on your Kubernetes cluster. In the spawn script setup, the `ant` CLI does the claiming and then calls a script you wrote, which may launch the sandbox on any platform. In the SDK poller setup, both jobs belong to your code.